`wordpress-lead-quality-attribution` is a skill in the WordPress Lead Generation & CRO - Automations.app plugin on the Claude marketplace. It measures qualified leads from a WordPress URL using aggregate reports. The skill diagnoses attribution, UTM coverage, accepted form events and CRM-qualified counts, where CRM refers to a customer relationship management system. It also compares forms or popups on qualified leads.